Medium is the default effort level for Claude Opus 5.5. Effort is a setting in which higher levels think longer and cost more, without always producing better work. On Anthropic's coding and knowledge-work evaluations, Opus 5.5 at Medium matched or beat Opus 5 at High. Anthropic's recommendation is to begin at Medium and move up to High when Medium stalls.